Discovering a wrong margin assumption after the sensitivity tables are finished forces a rebuild of everything downstream in a Discounted Cash Flow model. To catch errors earlier, Claude is instructed to seek the user's confirmation at five stages. It shows revenue, margins, shares and net debt once data is retrieved; then projected revenue and growth rates; then the full free cash flow schedule; then the weighted average cost of capital with its inputs; and, after terminal value and present value, the bridge EV (enterprise value) → equity value → per share. This step-by-step verification is a constraint of the dcf-model skill in Anthropic's financial-services repository.